**My Claude agent reads inbound support emails through a tool. Can a sender hijack it?**

*Also, does it matter where in the request the email text ends up?*

A sender can try. Anyone who influences content that reaches Claude might embed instructions meant to redirect it, an attack called indirect prompt injection. Inbound email is one such channel, along with webpages, user uploads and third-party APIs. Treat all of that content as untrusted.

Placement matters too. In Claude API requests, keep untrusted material inside `tool_result` blocks, which report a tool's output, and out of `system` prompts and plain user `text` blocks:

```json
{
  "role": "user",
  "content": [
    {
      "type": "tool_result",
      "tool_use_id": "toolu_01",
      "content": "Subject: Order status. Hello, where is my package?"
    }
  ]
}
```

This placement is one mitigation, and further hardening against prompt injection can be added on top of it.